A Claude Code plugin can move to a newer version on disk without anyone running an update command. Once a session has started, Claude Code refreshes certain marketplaces (the catalogs that plugins come from) and updates the stored copies of the plugins installed from them. Whether a given plugin gets this treatment depends on its marketplace having auto-update switched on.